**Asked Claude for restaurants near me on Android. No permission popup at all. What do I check?**

Claude for Android asks for permission when a feature such as location or calendar reading needs it. If the prompt never appears, go through these checks:

1. Make sure the app that Claude needs permissions for is installed on the phone and has been set up.
2. Open Settings > Apps > Claude and confirm that Claude for Android holds the permissions it requires.
3. Update your Android OS if it is behind.

For your particular request, also consider your plan: members of Team or Enterprise plans can't access the location tool at this time.